**Q: I'm going on holiday soon and dread the pile of "where are we on this?" pings. I already use a Slack channel with just me and Claude. Can that help?**

It can cover for you. In Claude Tag (Claude in Slack), you do three things in that channel before you leave. First, write a single handoff message describing the state of your work. Second, pin it. Third, tell Claude to answer from that message and to pause the channel's standing work, meaning the routines that post there on a schedule. The handoff and the instructions can share one message that begins with `@Claude`. While you're gone, teammates tag Claude in the channel and get their answers there.